**Scope and weight in TRES Finance reconciliation reports**

Two TRES Finance reports address period-end checking at different depths, and the tres-report-advisor skill in the TRES Finance plugin for Claude Code teaches Claude to match the depth to the need. Ledger Reconciliation sets on-chain data against book data. The skill describes it as the most comprehensive of the reconciliation reports: it has 57 columns spread over 7 tabs and applies 5 check layers. Asset Roll Forward tracks asset quantity movement with a safety check. When a user needs only a simple roll-forward check, the skill notes that Asset Roll Forward is the lighter and faster choice.

The lighter report has a limit that affects what Claude recommends. Asset Roll Forward is summary-level only, and individual transaction dates do not appear in it. A user who asks both how quantities moved and which transactions lay behind the movement cannot get everything from that one export. The skill tells Claude to recommend exporting Asset Roll Forward together with the Transaction Ledger, the basic transaction list showing sender, receiver, amount and chain.

Whichever report Claude settles on, the skill adds one fixed requirement: "Always include the `exportType` in your recommendation so users can reference it in the API or automation setup." The `exportType` is one of the values that a call to `availableReportTypes` in the TRES MCP GraphQL API returns for a report.